`ParentId` and `Guid` are two columns an admin notes in the `Get-Label` table of Microsoft Purview sensitivity labels:

```powershell
Get-Label | Sort-Object Priority | Format-Table Priority, DisplayName, Name, Guid, ParentId
```

A non-empty `ParentId` means the label is a sublabel. `Guid` holds the value that statements in the Claude for Office add-in's `access_policies` setting match against. For each label of interest, the admin records both values along with `DisplayName`.